Handling a declined request is the application's job on Claude Haiku 5.5. The model runs safety classifiers that can turn a Messages API request down, and there is no fallback on the server side for this model. Migrated code therefore needs a branch of its own for that case. The signal to test for in the response is `stop_reason: "refusal"`.